**Leftover `REPLACE_ME` placeholders and the Claude apps gateway AWS Terraform apply**

Unfilled placeholders are not allowed when Claude apps gateway is deployed on AWS with the Terraform example from anthropics/claude-code. Terraform reads the gateway's config file, and a precondition checks that the string `REPLACE_ME` appears nowhere in it. Only the template, `gateway.yaml.example`, is committed, while the working copy is ignored by git. An operator therefore runs `cp ../gateway.yaml.example ../gateway.yaml` first and substitutes real values for all the placeholders. The completed file that passes the check is `../gateway.yaml`.